**Getting a head start on EFS setup before hearing back**

*Tight launch date here. We emailed our Anthropic contact about offering EFS on Claude Platform on AWS and haven't had an answer yet. Can we work ahead in the meantime?*

Hold off. On Claude Platform on AWS, and equally on Claude Models on Google Cloud (Anthropic managed), everything in Enterprise Frontier Safeguards (EFS) setup that follows accepting the terms comes from your Anthropic account team. Those remaining steps should begin only once the team confirms that your organization can offer EFS to your customers. What you can finish without that confirmation is the terms step: an admin opens the Verification Portal from the Claude Console's Grants or Programs page and accepts the terms using the instructions for your platform.